Biomolecular research can involve predicting structures, docking, working in genomics, fine-tuning models and running inference, simulating, and validating workflows. One plugin listing in the Claude plugin marketplace on claude.com names each of these as an area that its skills cover. Made by NVIDIA BioNeMo, that plugin is the NVIDIA BioNeMo Agent Toolkit.